Authors of Claude Code plugin skills should watch for four errors: leaving bundled resources unreferenced in SKILL.md, addressing the reader in second person, overloading SKILL.md with content, and writing a trigger description that is too weak. Each appears with a bad and a good example under "Common Mistakes to Avoid" in skill-development, a skill in Anthropic's plugin-dev toolkit.